**A folder in the sandbox or in Amazon S3**

Where a skill can be stored depends on the sandbox that the session uses. With AgentCore Runtime as the sandbox, the Claude Managed Agents beta on Amazon Bedrock accepts a folder in the sandbox or a folder in Amazon S3. The S3 option is tied to AgentCore Runtime, so a session running tools on your own machine uses sandbox folders. These folders are how skills are supplied, because Amazon Bedrock has no prebuilt skills and no Skills API for Claude Managed Agents.